# Questions about the classifier in Claude Code's auto mode

In Auto permission mode, Claude Code works hands-off while a separate classifier model reviews most actions before they run.

**What is it built to stop?**
Escalations beyond the request. Examples include production deploys and migrations, force pushes, downloaded code piped straight into a shell, sensitive data sent to external endpoints, and the irreversible destruction of files that predate the session. The guardrails are still evolving, so check the Claude Code docs for the current block and allow lists.

**Does it interrupt routine development?**
Everyday work passes: local edits in your project, dependency installs from your lock file and read-only requests.

**Can Claude push to the default branch?**
Yes. Pushes to any branch of the repository you are working in are let through, the default branch included.

**Is there an exception for pushes?**
One exception covers any other branch whose name marks it as a deploy target, such as `production` or `gh-pages`. The classifier judges a push to such a branch on its own terms.

**Will it notice a bug in Claude's code?**
No. It checks intent and not correctness. A requested authentication refactor that comes out broken still gets through, since broken code is not dangerous in the sense the classifier looks for.

**What catches the bug, then?**
A stop hook that runs your tests. Auto mode guards intent before most actions during the run, and the stop hook confirms that the code actually runs once Claude finishes. Use the two together.